A product manager asks an AI assistant how many people are using the app. She gets a figure that doesn't match her colleague's, although both came from real fields in the warehouse.

Anthropic's June 3, 2026 article on self-service data analytics with Claude names this failure "concept <> entity ambiguity". An analytics agent faces hundreds of viable options in a data model, out of potentially millions of fields, and is unable to choose the fields that best answer the user's question. The authors' own example is measuring active users, which depends on three decisions: which actions count as being "active", whether fraudulent users are included, and which lookback window is used. In Anthropic's stack, data foundations and sources of truth address the problem by shrinking the plausible entities until a single governed answer remains.